# Code review: runtime client for a Claude Managed Agents session

The change under review drives one session, meaning one run of a hosted agent in Claude Managed Agents. The author's outline of its logic:

1. Create the session.
2. Send `user.message` to start the work.
3. Open the event stream.
4. Collect tool-use events with `evaluated_permission` of `ask` in a list, and confirm them all once the loop ends.
5. Log any other event type and move on.

**Steps 2 and 3 are reversed.** Open the event stream first, and send the kickoff only after it is open. The same order applies if the kickoff becomes `user.define_outcome` later.

**Step 4 leaves calls hanging.** An `evaluated_permission` of `ask` means that the tool call is paused for the client's approval. The pause lasts indefinitely, until a `user.tool_confirmation` event is sent, and without async tools the paused call blocks new messages too. Deferring the confirmations to the end means the agent waits on the client while the client waits on the agent. Send `user.tool_confirmation` inside the loop, at the moment each such tool-use event arrives, and do so for every one.

**Step 5 swallows custom tool calls.** This agent declares custom tools, and calls to them show up as `agent.custom_tool_use` events. Logging is not handling. The runtime needs a real branch that deals with each of these events.

Requested changes: swap steps 2 and 3, move confirmations into the loop, and add the `agent.custom_tool_use` branch ahead of the catch-all logger.